**Q: What am I supposed to reflect on at the end of Claude Academy's Creative Value Lens lesson?**

The lesson, part of the AI Fluency for Creative Work course, closes with two reflection questions. They follow an exercise in which you rate three of your own pieces on Expression, Connection, and Distinctiveness, the three dimensions of creative value. The first question asks you to identify the rating you found toughest to justify, and to decide whether the difficulty came from the work or from your honesty about it. The second asks which of the three dimensions would hurt most if it changed and you didn't notice.